The ClinicalTrials.gov connector, which lets Claude search the NIH/NLM clinical trial registry, is added to an organization on a Claude Team or Enterprise plan by an organization Owner. The steps are:

1. Navigate to Admin settings > Connectors.
2. Click "Browse connectors".
3. Click "ClinicalTrials.gov".
4. Click "Add to your team".